**All my config files are patched for the trip back to self-hosted Claude Managed Agents 0.18.0. Am I done, or does infrastructure outside the app need work too?**

Releases 0.18.0 and earlier can need changes beyond the files. They ignore an environment's own list of hosts and any changes to what a role may do, so enforce those limits in your firewall or identity provider.

Check your connection pooler as well. These releases can stall behind PgBouncer 1.26 or later in transaction mode, so leave transaction mode if that describes your setup.

If you run your own authorization service, review its rules too: these releases ask only about whole resources, so a rule that denies part of one must deny all of it before you roll back.